# Worked example: settling a signup debate with Claude Tag

A product team keeps its analytics tables in Snowflake, which makes Snowflake its data warehouse, and its Slack metrics channel has a connection to that warehouse. This is the kind of team that Claude Tag's data-question feature serves: people whose answers come from a warehouse such as Snowflake or BigQuery and whose questions are raised in Slack.

One afternoon the channel is arguing about two drops in signups during the last quarter. A number would end the argument, so a team member mentions Claude Tag in the channel where the discussion is happening:

```text
@Claude show signup growth by week for the last quarter, and explain the two dips people were debating above.
```

The prompt names the metric (signup growth), the interval (by week) and the period (the last quarter). It also points to the debate above, so the explanation addresses the two dips that people were discussing.

Claude turns the question into a warehouse query and reports its progress in the thread. The chart of weekly signup growth and a short answer then appear in that thread, where the people in the debate can see them.

A second team member wants to view the numbers by month instead of by week. She did not write the original prompt, and that makes no difference: anyone in the thread can ask Claude Tag for a different cut of the same data, so she replies there with her request.